**Email address display rules in the Zoom API**

Zoom's email address display rules limit when an external participant's email is shown. The partner-built Zoom plugin's API Architecture guide lists three cases, and the address appears only in these. First, the participant entered their email during registration. Second, the host provided the email through calendar integration, an authentication exception or a breakout room assignment. Third, a CSV was imported for webinar panelists or attendees.